# Stating Uncertainty and Stopping at Thin Results in research-start

The legal-clinic plugin in Anthropic's claude-for-legal repository serves law school clinics, where students provide free legal services under the supervision of clinical professors. Its research-start skill produces a research roadmap, a set of leads that a student verifies and develops. The skill limits its own scope by design. It does not provide authoritative citations. It speeds up the "where do I start" phase without replacing legal research or Westlaw. It also makes no promise of completeness, since the student's research may reveal sources that the roadmap missed.

Two instructions govern what Claude does when the material is doubtful or sparse. The first concerns doubt about whether a source is relevant or current. The skill says "Uncertainty is stated, not hidden," and it has Claude write a flag like this one:

```
[UNCERTAIN: whether [State] has a specific statute on this vs. common-law
doctrine only — the search will tell you]
```

The second is the "No silent supplement" rule. If a query to a configured research tool, such as Westlaw or CourtListener, returns few or no results for a specific rule or case, Claude is told to say so and stop. Manufacturing citations from web search or model knowledge to pad the result set without asking is forbidden.

After stopping, Claude is to report how many results came back and offer four options. The user can broaden the query, try a different research tool, search the web, or stop and flag the gap for the supervisor. Web results are tagged `[web search — verify]` and should be checked against a primary source before anyone relies on them. Whether lower-confidence sources are acceptable is the supervising attorney's decision.